The webinar endpoints in the Dashboards tag of the Zoom Accounts API follow the same structure as the meeting endpoints under `/metrics/meetings`. The Accounts reference of the Zoom plugin for Claude lists them, with `qos` referring to quality of service:

```
GET /metrics/webinars
GET /metrics/webinars/{webinarId}
GET /metrics/webinars/{webinarId}/participants
GET /metrics/webinars/{webinarId}/participants/qos
GET /metrics/webinars/{webinarId}/participants/{participantId}/qos
GET /metrics/webinars/{webinarId}/participants/satisfaction
GET /metrics/webinars/{webinarId}/participants/sharing
```

The `satisfaction` path gets post-webinar feedback and has the operation ID `participantWebinarFeedback`.